David-Alexandre Jost, Chief Technology and Innovations Officer of the Epilepsy Foundation, said that speed was not the only value of writing the Foundation's AWS Imagine grant with Claude. The single day he spent on it went into shaping a strong story about Sage, the Foundation's AI epilepsy assistant, rather than staring at a blank page. He told Anthropic that the experience held a lot of lessons and that he was taking them back to the core and development teams so more staff could work this way.